**Shortening the wait while keeping the model's capability**

Sometimes a Claude API application must feel faster, yet the team wants the model to remain exactly as capable as before. Three levers target that goal: caching the prompt, streaming the response, and adjusting how thinking is displayed. Each is intended to cut either the total wait or the portion of it that a person notices. Together, prompt caching, streaming and thinking display form the kind of latency lever known as request and display settings.